**Q: My first Claude Code plugin is nearly finished. What does the plugin-dev toolkit say I should do about testing it and writing it up?**

The plugin-dev skills emphasize three testing practices. Validate configurations before deployment, test hooks (the plugin's event-driven automation) with sample inputs, and use debug mode, which you start with this command:

```bash
claude --debug
```

For the write-up, the skills emphasize three documentation practices: clear README files, documented environment variables and usage examples. The plugin-dev README lists both groups among its best practices, next to Security First and Portability, and says that all of the toolkit's skills emphasize them.